A DevOps engineer's Python service caught an error about an oversized message and logged the job as failed. Minutes later she noticed that configuration files in the working folder were still being modified.

Her service uses a `ClaudeSDKClient` from the Python Agent SDK, and the error was `CLIJSONDecodeError`, raised when one message from Claude Code is longer than `max_buffer_size`. After this error the client receives no more messages, but Claude Code keeps running and can still make changes. A client held open needs `disconnect()` called on it:

```python
await client.disconnect()
```

Nothing is rolled back. Any change a tool already made stays in place, and the tool call whose message was too long may have made one too. After disconnecting, she can start a new `query()` or `ClaudeSDKClient` with a larger `max_buffer_size` and resume the session.